A museum uses an audio-guide writing tool, but it bought the tool from a regional distributor and never signed anything with the company that makes it. Now the museum's name turns up in the batch of clients being screened for Anthropic's safeguards program.

For Enterprise Frontier Safeguards (EFS) on Claude Platform, eligibility is limited to customers who have a direct agreement with the platform. The museum has none, so the toolmaker treats it as a customer without EFS and drops it from the batch.

Order matters for the remaining clients too. If the toolmaker has criteria that Anthropic approved in writing, it applies those first and only afterwards matches customers against Anthropic's eligibility list. The screening code should therefore filter on direct agreement, then on any approved criteria, then on the list.